`$block instanceof ThinkingBlock` is one of two checks that identify a thinking block, the content block carrying Claude's extended thinking, in an Anthropic PHP SDK response. The other is the string comparison `$block->type === 'thinking'`, which also works. The `instanceof` form has one advantage: it narrows the type of `$block` for PHPStan.

```php
use Anthropic\Messages\ThinkingBlock;

if ($block instanceof ThinkingBlock) {
    echo $block->thinking;
}
```